**Where to find a starting point for Claude apps gateway on AWS**

Someone who wants to run Claude apps gateway on AWS in front of Amazon Bedrock can start from a set of reference deployment files published on GitHub. These files come with a caveat: they show a deployment that works, but they are not a supported production deployment, and each user is expected to adapt them to their own environment. Bedrock serves as the upstream in this setup. The files live in the anthropics/claude-code repository, under `examples/gateway/aws`.